**Claude Code in Money Forward's pull request reviews**

Claude Code was integrated into Money Forward's pull request (PR) workflows through an internal template that the team built from its own style guide. The company then tested several options side by side, and Anthropic's case study reports that teams consistently found Claude Code's reviews the most useful. Developers could fix issues before a human reviewer saw the code, which raised overall PR quality and made reviewers' jobs significantly easier.